The Projects page in Claude has three tabs: "Your projects," "Organization," and "Shared with you." "Your projects" lists the projects that the user created. "Organization" lists projects that other members have shared with the organization. A user who can't find a project should check all three tabs.